`portfolio-observations-and-opportunities` belongs to the BlackRock Advisor Center plugin in the Claude marketplace. The skill reviews four kinds of material: returned portfolio opportunity checks, fund-health details, Funds to Explore, and approved follow-up links. Its listing says it should be used when a user asks, for example, to show opportunities or to explain why a fund is flagged.